**Q: Cowork tasks feel slow for some of our people. Is there anything in the telemetry that would show where the time goes?**

Yes, provided an admin has set up OpenTelemetry monitoring, which Cowork offers on Team and Enterprise plans. Track two timings in the exported events to identify performance bottlenecks: API request durations and tool execution times.

For the first, each API request event (`api_request`) carries `duration_ms`, the request duration in milliseconds. For the second, analyze the tool result events, from which you can work out average execution times for tools. Comparing the two helps you see whether the time goes to requests to Claude or to the tools a task runs. For sessions on a user's computer, monitoring requires Claude desktop app version 1.1.4173 or later.